**`Agent` and its former name `Task`**

`Agent` is the current name of the Claude Agent SDK tool that delegates work to subagents, which are agents with their own instructions, tools and expertise. Before claude-agent-sdk 0.2, the tool was named `Task`. The old name is still accepted, so `Task` and `Agent` refer to one tool and not to two separate features. The Claude Cookbook's Python chief of staff agent enables delegation under the current name in `ClaudeAgentOptions`:

```python
allowed_tools=["Agent"]
```